Before her team adopts any add-on for its coding agents, an engineering manager writes down what it is made of, so that her developers know which underlying tools they will be relying on. The team is considering one that works with Microsoft's business data platform.

For the Microsoft Dataverse plugin in the Claude plugin marketplace, her list has four entries. The plugin is built on the official Dataverse MCP server, the Dataverse CLI, the Python SDK, and the PAC CLI. Two of these are command-line interfaces (the Dataverse CLI and the PAC CLI), one is a software development kit for Python, and one is an MCP server. The plugin uses these four tools to connect AI coding agents with Microsoft Dataverse, the data platform behind Dynamics 365 and Power Platform.